The same upgrade script gives two different outcomes at a video-game studio. A standalone dialogue agent accepts the new model, but is no longer tied to the place where its inference used to run. A quest-design agent, which lists other agents, rejects the update with a 400 error.

Both outcomes come from one omission. In Claude Managed Agents (beta), `inference_geo` in the agent's `model` field pins where inference runs. An update to a new model that leaves it out makes the agent lose its pin. If the agent lists other agents that have the same pin, the API returns a 400 error instead. Send the pin in the update. In Python:

```python
client.beta.agents.update(
    agent.id,
    version=agent.version,
    model={"id": "claude-opus-5-6", "effort": "medium", "inference_geo": "us"},
)
```

The field is `inferenceGeo` in Java and PHP, and `InferenceGeo` in C# and Go.